**`BetaWaitTool20261101`: who does the waiting**

The wait tool, `BetaWaitTool20261101`, does not make the Claude beta Messages API pause. Anthropic's reference states plainly: "The API does not wait." After the model issues a `wait` call, timing is left to the developer, who sends the next request when a result from a running tool call is ready, or when a time limit has passed. That limit is any `timeout_seconds` in the `wait` call's input, or the developer's own `max_wait_seconds`.